Fourteen days is the window for saving a cloud session after moving it into a Claude Code project: unarchive the original in that time and you keep it. A moved claude.ai chat has no such escape, since its deletion can't be stopped. Automatic removal of the archived original happens no sooner than 14 days after the move and leaves the project's thread in place. Certain originals are exempt, among them those moved before the dialog first showed you a 14-day notice. These rules follow from **Move to project** in Projects, a public beta.